`SetupControllers()` is an example function in the Windows Meeting SDK authentication guide of the Zoom plugin for Claude (`anthropics/knowledge-work-plugins`), meant to be called only after `MEETING_STATUS_INMEETING`. Its audio part obtains the `IMeetingAudioController` from the meeting service, checks that the pointer is not null, calls `JoinVoip()`, and then mutes the app's own user with `MuteAudio(0, true)`.

```cpp
IMeetingAudioController* audioCtrl = g_meetingService->GetMeetingAudioController();
if (audioCtrl) {
    audioCtrl->JoinVoip();
    audioCtrl->MuteAudio(0, true);  // Mute self
}
```